**Check the Zoom developer UI before editing production code**

Before production code is changed because of a Zoom credential label, the current labels should be verified in the Zoom developer UI. The reason is that Zoom's documentation uses several names: one page says `SDK key`, another says `API key`, and the quickstart code has `ZOOM_API_KEY`. Such differences are to be read as naming drift between the portal and the documentation. This guidance comes from the Scribe skill, which covers Zoom's file/storage transcription service in the partner-built Zoom plugin for Claude, found in the anthropics/knowledge-work-plugins repository.